**Skipped steps and their consequences in a self-hosted Claude Managed Agents restore**

Some restore steps look optional because the commands around them may still run. Each one below has a cost when omitted.

**Not copying `/workspace` files (any deployment).** Sessions created since the backup lose those files. Copying them does not stop a separate effect: turns that had not finished run again, so their tool calls can repeat.

**Leaving Anthropic variables in the shell (Docker Compose).** Compose forwards their values to your server, which then makes model calls with them. Clear them, and issue every `docker compose` command of the restore from that same terminal:

```bash
unset ANTHROPIC_BASE_URL ANTHROPIC_API_KEY ANTHROPIC_AUTH_TOKEN
```

**Leaving `CMA_SANDBOX_WORKSPACE_KEEP` set (Docker Compose).** You turned idle cleanup off for the restore, and a value in the terminal can turn it on again. Ahead of `docker compose down`, run:

```bash
unset CMA_SANDBOX_WORKSPACE_KEEP
```

**Starting without an administrator login (Kubernetes).** Creating, renaming, and deleting databases all depend on it. The backup's destination is created by an administrator connected to the `postgres` database, with `<database>` and `<role>` taken from the server's connection string:

```sql
CREATE DATABASE <database>_restored OWNER <role>;
```

**Postponing access settings on the new database.** Until the current database's `CONNECT` restrictions and default privileges are repeated there, any PostgreSQL role can connect and read live session text. Apply them right after the create statement.